# How to give a custom role its own default effort level (Claude Enterprise)

On a Claude Enterprise plan, a custom role can have its own default model and its own default effort level, which is the effort level that new conversations on the role's default model start at. Both are set in the role editor.

1. Click the role you want to edit, or create a new role.
2. Open the **Models** tab and select a model under **Default model**. Until you choose a specific model, the role shows "Organization default." The list lets you select only models that the role has access to.
3. Still under **Default model**, open the effort level dropdown list and choose an option.
4. Click "Save changes."

## Choosing in the effort dropdown

The dropdown has two kinds of option:

- **Use Anthropic's recommended default effort** follows Anthropic's recommended effort level for the default model. It updates automatically when the recommendation changes.
- **A specific level from the list** starts conversations at the level you pick.

The levels on offer depend on the model selected in step 2, and some models don't support effort level settings at all.

## The limit on what you can choose

An effort cap is the highest effort level that members can select for a model. The role's default effort can't be higher than the organization's effort cap for the default model. The rule also holds after you save: if someone later lowers that cap below the role's current default effort, the default effort is lowered to match the new cap.

Members can still change the effort level for any conversation, within the organization's cap for that model and any cap set by their custom role.